Agents, Sessions, and Environments are the three endpoint groups in the Claude Managed Agents API reference, and all three APIs are in beta. The Agents API (`POST /v1/agents`) defines reusable, versioned agent configurations. The Sessions API (`POST /v1/sessions`) runs stateful agent sessions in managed cloud sandboxes. The Environments API (`POST /v1/environments`) configures sandbox templates for those sessions.